**Which form of Cowork can be BAA-eligible**

Where Cowork runs determines whether Anthropic's Business Associate Agreement (BAA) can apply to it on Claude Enterprise. The cloud form has no coverage. The desktop form qualifies on one condition: the Primary Owner has applied the HIPAA configuration, a step beyond enabling HIPAA for the organization. An administrator who wants Cowork within the BAA therefore needs Cowork in Claude Desktop with that configuration in place, not Cowork in the cloud.